**Q: I just want my Python script to print a line whenever Claude adds a todo or ticks one off. Where do I hook in with the Claude Agent SDK?**

Todo activity reaches you as tool calls inside assistant messages. Import `query`, `ClaudeAgentOptions`, `AssistantMessage` and `ToolUseBlock` from `claude_agent_sdk`, loop over the stream, and skip everything that isn't a `ToolUseBlock` inside an `AssistantMessage`. Then act on blocks named `TaskCreate` (a new task) or `TaskUpdate` (a change to one).

```python
import asyncio
from claude_agent_sdk import query, ClaudeAgentOptions, AssistantMessage, ToolUseBlock

async def main():
    try:
        async for message in query(
            prompt="Create a static website and track progress with todos",
            options=ClaudeAgentOptions(max_turns=15, permission_mode="acceptEdits", env={"CLAUDE_CODE_ENABLE_TODO_TOOLS": "1"}),
        ):
            if not isinstance(message, AssistantMessage):
                continue
            for block in message.content:
                if not isinstance(block, ToolUseBlock):
                    continue
                if block.name in ("TaskCreate", "TaskUpdate"):
                    print(block.name, block.input)
    except Exception as error:
        print(f"Session ended with an error: {error}")

asyncio.run(main())
```

The `env` entry keeps the Task tools on models where Claude Code doesn't provide them by default.